# Decision guide: one Claude model, an advisor, or an orchestrator?

Claude Platform lets you combine two models in one workload. Answer these questions in order before you build a pairing.

**Have you tuned the model you already run?** Sweep its effort setting first: run your tasks at each level and record score and spend. Most workloads need nothing further.

**Did the sweep leave a quality gap?** Find out what the stronger model costs alone at low effort. That is still a single-model setup.

**Is the work serial, and hard only in spots?** The advisor strategy fits this shape. A smaller model, called the executor, runs the loop and turns to a frontier model on demand for plans and corrections. A coding agent that takes many turns between a few real decisions is the typical case. Spending on the frontier model rises with how often the executor gets stuck.

**Does the work fan out?** The orchestrator strategy suits genuinely independent files, documents or cases, especially when there is more than one context window of material. Here the frontier model runs the loop itself. It plans, dispatches the bulk work to other models and synthesizes the results. Its cost depends on how hard the pieces are to coordinate.

**Does the pairing actually win?** Build it only when it beats the single model's entire curve of score against spend, and not just one setting on that curve. Use your own workload and two baselines:

- the same model at lower effort
- the next model down, running alone